A setup checklist for sending photos to Claude needs no "enable image support" step, whether the photos go into a direct request or into an agent session. Both routes accept images without activation. The direct route is the Messages API, the agent route is Claude Managed Agents, and in each of them vision (Claude's image input) is always on.